**Resumption token versus fallback credit token**

On Claude API requests that enable Resumable Messages (beta, header `resumption-2026-10-08`), the resumption token takes the place of the fallback credit token. The credit it gives is the same. It matters when Claude refuses partway through a turn, since a different model might then be able to take that turn over. A takeover is only a possibility: the refused response reports in `stop_details.resumption` whether one is available, and some refusals come with no token.